Session calls in the Claude Managed Agents beta use the header `managed-agents-2026-04-01`, and that includes the call that attaches a memory store to a session. Although a memory store is involved, the operation is a session call. The memory header `agent-memory-2026-07-22` belongs to memory store endpoints, where it replaces `managed-agents-2026-04-01` and where sending both returns a 400. With the Anthropic SDK, `client.beta.sessions.*` sets the session header automatically.